**A friend at another company showed me their rate limit output, and the same model group has more models in it than mine. Is my response broken?**

Probably nothing is wrong. In Claude's Rate Limits API, the `models` array on an entry covers the models that the calling organization has access to. Two organizations with different access can therefore see different lists for the same group.

Within your own organization the list is complete: it holds every model ID and alias that counts against the group, and each model string you pass to the Messages API is found in exactly one `model_group` entry. Code that maps models to groups should read that mapping from your organization's response instead of copying someone else's.